**The Zoom plugin's Contact Center scenarios, and the agent notes app**

Anthropic's knowledge-work-plugins repository on GitHub holds a partner-built Zoom plugin, a Claude plugin for planning, building and debugging Zoom integrations. Its contact-center skill includes a file of high-level scenarios, `skills/contact-center/scenarios/high-level-scenarios.md`, which sketches five ways of integrating with Zoom Contact Center. They are an agent notes app, a web chat campaign launch, mobile chat and video built on the native SDK, a campaign-mode channel router, and a Smart Embed CRM integration. Each one is written as a goal followed by a short numbered flow.

The first pattern, the agent notes app, has one goal: the notes an agent writes should follow engagement context switching. An engagement is identified by an `engagementId`, and the selected engagement can change while the agent works.

Three steps set the app up. It calls `config` on the Zoom Apps SDK with engagement capabilities. It then loads two things, `getEngagementContext` and `getEngagementStatus`. Finally it stores notes by `engagementId`, so every note belongs to a particular engagement.

Two events drive the app afterwards. When `onEngagementContextChange` fires, the app swaps its UI state over to the engagement that is now selected. When `onEngagementStatusChange` reports `end`, the app either finalizes or clears the draft for that engagement. The scenario lists both outcomes and does not say when to prefer one over the other.

The setup calls and the events come in matching pairs. Context is loaded with `getEngagementContext` and followed through `onEngagementContextChange`, while status is loaded with `getEngagementStatus` and followed through `onEngagementStatusChange`.